Users of Erin's chat interface often type three follow-up messages while the agent is still working, then press Stop. They expect Stop to clear everything, including the messages still waiting in line.

The interrupt control request in the Claude Agent SDK for TypeScript has an option for that. Version 0.3.219 added `cancel_queued` to the request, which cancels queued and pending-dispatch messages alongside the abort. The matching capability is named `interrupt_cancel_queued_v1`.

The field is opt-in, so Erin has to set `cancel_queued` on the interrupt control request that her Stop button sends. She could also offer a second button that sends the interrupt without it, for users who do not want to cancel their waiting messages. Her application needs 0.3.219 or later.